**Q: I forgot to record something that happened last week. My understanding is that `/matter-update` in the claude-for-legal litigation plugin lets me backdate the entry. True? And how much do I need to write?**

Yes, you can set an earlier date. In the litigation-legal plugin of anthropics/claude-for-legal, the `matter-update` skill defaults the event date to today but tells Claude to accept an override, and capturing an event from last week is the very example it gives. As for length, the summary is a one-paragraph narrative. That paragraph should cover three things: what happened, what it means and any immediate implication for the matter.